Developers who want to try things hands-on in a workshop, see new capabilities demonstrated live, and talk with the teams behind Claude can do all three in a single day at an event that Anthropic hosts. The event belongs to a series of one-day developer gatherings, and the name of that series is Code with Claude.